A hobbyist's Linux viewer is now being called once per frame, yet the window stays blank. She holds a pointer to the frame and has to get its dimensions and pixels out before anything can be shown.

In the Zoom Video SDK callback `onRawDataFrameReceived`, that pointer is a `YUVRawDataI420` object. The Zoom plugin's Linux Video SDK guide reads the size with `GetStreamWidth()` and `GetStreamHeight()`, and the brightness and color planes with `GetYBuffer()`, `GetUBuffer()` and `GetVBuffer()`:

```cpp
int width = data->GetStreamWidth();
int height = data->GetStreamHeight();

char* yBuffer = data->GetYBuffer();
char* uBuffer = data->GetUBuffer();
char* vBuffer = data->GetVBuffer();

unsigned char* rgbBuffer = ConvertYUVToRGB(yBuffer, uBuffer, vBuffer, width, height);
RenderFrame(rgbBuffer, width, height);
```

The last two lines stand for her own work: converting the frame to RGB, then rendering it with Qt, GTK, SDL or OpenGL.